# List Versus Remove: Comparing Two Federation Rule Workspace Calls in the Claude API

The Claude API offers three beta organization operations for federation rule workspaces: one to add (Add Federation Rule Workspace), one to list (List Federation Rule Workspaces) and one to remove (Remove Federation Rule Workspace). This comparison covers the last two, which differ in method and in path while asking for the same credential.

| | List Federation Rule Workspaces | Remove Federation Rule Workspace |
|---|---|---|
| HTTP method | `GET` | `DELETE` |
| Path parameters | `federation_rule_id` | `federation_rule_id` and `workspace_id` |
| Credential | OAuth access token with `org:admin` scope | OAuth access token with `org:admin` scope |
| Admin API key | Not accepted | Not accepted |

## How the paths differ

The list request ends at the `workspaces` segment and names only the federation rule:

```
GET /v1/organizations/federation_rules/{federation_rule_id}/workspaces
```

The remove request extends that same path by one segment, so it names both the rule and a single workspace:

```
DELETE /v1/organizations/federation_rules/{federation_rule_id}/workspaces/{workspace_id}
```

A caller therefore needs one identifier to list and two identifiers to remove.

## What stays the same

Authorization does not depend on the method. The `GET` call requires the `org:admin` scope on its OAuth access token just as the `DELETE` call does, and neither of them takes an Admin API key. For background, the Claude API documentation links both endpoints to the guide "Manage WIF with the Admin API," where WIF stands for workload identity federation.